**Running a marketplace plugin scan without a static API key**

A repository that wants no static Anthropic key can have its job's GitHub OIDC token exchanged for a short-lived access token through Workload Identity Federation. Four things are required: `id-token: write` in the calling job's permissions, an organization UUID in `anthropic-organization-id`, a service account ID (`svac_...`) in `anthropic-service-account-id`, and a rule ID (`fdrl_...`).

```yaml
    permissions:
      contents: read
      id-token: write
```

In the `scan-plugins` action from anthropics/claude-plugins-community, the rule ID goes in `anthropic-federation-rule-id`, and setting that input is what makes the action mint and exchange the token.